File persistence in the Claude Files API ends in one of two ways. A file can be deleted, or it can reach an expiry, which is optional and chosen at upload. An upload with no expiry stays in place until it is deleted. In the Anthropic Python SDK (0.124.0 or later, no beta header), deletion is a call that takes the file's ID:

```python
client.files.delete("file_011CNha8iCJcU1wXNR6q4V8w")
```